What justifies departing from a stronger model's advice? Trying a recommended step and watching it fail does, and so does a primary source, such as a file or paper, that contradicts a particular claim. The executor model's own test passing does not: that result indicates the test and the advice are checking different things. Short of those two grounds, the advice carries serious weight. This standard is set for Claude Haiku 4.5 by the Haiku coding prompt, Anthropic's system prompt for coding workloads on the beta advisor tool in the Claude API.